**Can a token countdown back a promise about maximum cost?**

Not by itself. A product team that wants to state a firm upper bound on what each agent run costs, or how long it takes, needs something enforced. Claude Opus 4.8 and other supported models treat the loop-wide countdown as advice, and may sometimes overspend it to complete an action that would be worse to abandon halfway. The countdown comes from task budgets, a Claude Messages API beta turned on with `task-budgets-2026-03-13`; a hard cap requires adding a reasonable `max_tokens` value alongside it.